Showing both month-to-date Zoom Video SDK usage and a full-month forecast takes three helper functions. `calculateMonthlyUsage(year, month)` supplies `usage`, with the period, session count and participant-minutes. `estimateMonthlyCost()` prices those minutes using example tiers that should be checked against current Zoom pricing. `projectMonthlyUsage(totalParticipantMinutes, dayOfMonth, daysInMonth)` supplies `projection`. They are combined this way in `getUsageDashboard()`, from the minutes-calculation guide of the partner-built Zoom plugin in anthropics/knowledge-work-plugins:

```javascript
currentMonth: {
  period: usage.period,
  totalSessions: usage.totalSessions,
  totalParticipantMinutes: usage.totalParticipantMinutes,
  estimatedCost: estimateMonthlyCost(usage.totalParticipantMinutes)
},
projection: {
  projectedMinutes: projection.projectedMonthlyUsage,
  projectedCost: projection.projectedCost,
  dailyAverage: projection.dailyAverage
},
```